**Design note: what survives repeated compactions in a long queue**

*Context.* A support agent built on the Anthropic Python SDK's `client.beta.messages.tool_runner` (a beta interface) processes tickets one after another. SDK-based compaction, switched on with `compaction_control`, summarizes and clears the history whenever token usage crosses the configured threshold. A team on Opus 4.6 is advised to use server-side compaction instead. The observations below come from the run in the Claude Cookbook tutorial "Automatic context compaction", dated November 24, 2025, which used a 5,000-token threshold.

*Plan for more than one compaction.* Context refills after each reset. Following the first compaction, per-turn input started at 1,774 tokens on turn 17, reached 4,914 tokens by turn 24, and a second compaction followed. Early work may thus pass through several summaries before the run ends.

*Earlier records were carried forward.* The second summary repeated the task overview and the entries for TICKET-1 and TICKET-2 from the first summary, then added TICKET-3, TICKET-4 and the unfinished TICKET-5. The summaries were cumulative, so the history of completed tickets outlasted the second reset.

*Detail was traded for outcomes.* Each closed ticket was kept as its issue, category, priority, team, status and one line describing the response. TICKET-4's reply, for instance, became "Explained that Product Success team will provide detailed plan comparison and feature breakdown". The drafted text itself and the full tool results were not retained in the summary.

*Looked-up knowledge was kept apart from ticket records.* A dedicated part of the summary held facts from knowledge base searches, including the 1-hour expiry of password reset links and the 5-7 business day refund time. Later tickets could draw on those facts with the raw search output gone.